Unless told otherwise, a Claude Managed Agent may create, edit and delete files in the directory where a memory store (public beta, text documents kept across sessions) is mounted. That default corresponds to `"read_write"`, one of two values for the optional `access` field on the session's resource entry; the other is `"read_only"`. The smallest valid entry carries just `type` and `memory_store_id` (the store's `memstore_...` ID), so the Python SDK session below gets read-write access.

```python
session = client.beta.sessions.create(
    agent=agent.id,
    environment_id=environment.id,
    resources=[{"type": "memory_store", "memory_store_id": store.id}],
)
```